**The body of `toScreenshot()` in TypeScript**

`toScreenshot()` is a helper you write for a beta computer toolset driver in Anthropic's TypeScript SDK. It takes the real cursor position in display pixels and returns screenshot pixels, ready for `cursor_position` to report. Conversion the other way is handled by `toDisplay()`, which throws `new ToolError(...)`, imported from `@anthropic-ai/sdk/helpers/beta/toolsets`, when a point lies outside the screenshot.

```typescript
const SCREENSHOT_SIZE = { width: 1280, height: 720 };
const DISPLAY_SIZE = { width: 2560, height: 1440 };

function toScreenshot(x: number, y: number): [number, number] {
  return [
    Math.floor((x * SCREENSHOT_SIZE.width) / DISPLAY_SIZE.width),
    Math.floor((y * SCREENSHOT_SIZE.height) / DISPLAY_SIZE.height)
  ];
}
```